`github.com/anthropics/anthropic-sdk-go/v2/option` is the import path of the `option` package in version 2.0.0 of Anthropic's Go SDK, the first version to use Claude API version `2026-10-21`. It replaces `github.com/anthropics/anthropic-sdk-go/option`. The same rule holds for the root import and every other package of the SDK: each must start with the new module path, `github.com/anthropics/anthropic-sdk-go/v2`. With all imports changed, fetch the module:

```bash
go get github.com/anthropics/anthropic-sdk-go/v2
```

Code that calls models numbered 4.6 or lower on Amazon Bedrock stays on its current SDK version.